Connection data from the tunnel client of a Claude Enterprise MCP tunnel goes to Anthropic when the client connects. It consists of the tunnel ID, the names that the organization gave its routes (for example `docs`), and the versions of both the tunnel client and the proxy. For a deployment that uses Helm, the version of the chart is included too.